A freelance integrator building a dashboard for an architecture firm wants a detail view: when someone clicks a row, the page should load just that one record. He is unsure where the record's identifier goes in the request.

For groups in the Claude Compliance API, it goes in the path. The Get Compliance Group endpoint is `GET /v1/compliance/groups/{group_id}`, and it returns the one group that `group_id` identifies. His click handler can build the path like this:

```python
def group_path(group_id):
    return f"/v1/compliance/groups/{group_id}"
```

The request method is GET. The identifier is the final segment, appended after a slash to the same `/v1/compliance/groups` path that the List Compliance Groups endpoint uses. The dashboard's table view and its detail view therefore share a prefix and differ only in whether a `group_id` follows it.